Routing a connection's requests to the OAuth app's owner is stated in a Claude Platform OAuth (beta) pushed authorization request (PAR) as `connection_auth_target=platform`. Organization-wide approval by an administrator is stated as `connection_type=organization_shared`. Neither value varies from one customer to the next. Two more parameters are constant in the same way, `response_type=code` and `code_challenge_method=S256`, which brings the fixed parameters to four. A sign-in request follows its own rules where they differ from these.